Soft delete is the term for what archiving does to a service account, federation issuer or federation rule in the Claude Admin API's Workload Identity Federation (WIF) endpoints. The operation is idempotent, so a second archive request for the same resource succeeds like the first. An archived item drops out of default list results and reappears only when the list request carries `include_archived=true`. One exception limits the operation: an issuer or service account that a live rule references returns `400` until that rule is archived.